**Can one retry policy cover every failed Claude Tag API call, or does it need branches?**

It needs branches. The Claude Tag API (beta, Claude Enterprise organizations only) calls for a different action per status:

- **`429`:** Wait the number of seconds in the `retry-after` header, then resend.
- **`409` with no error code:** Read the resource again, and resend only if you still need the change.
- **`500` or `503`:** Resend the unchanged request with exponential backoff, and limit the number of attempts.

The last branch has two exclusions. The plain resend doesn't apply to a request that creates a Claude Tag Bundle, or to a request for a Bundle's repositories or plugins. A `409` that carries `error.details.error_code` is handled by looking up that code.